**Q: We're getting our Claude connector ready for Verified review, and it requires sign-in. My plan was to borrow a friendly customer's login and paste it into the developer portal so it's all there for the reviewer. Any problem with that?**

Both parts of the plan need to change. For Verified review of a Claude connector that needs sign-in, use a test or sandbox account, not a real customer account. Also keep credentials out of the developer portal.

Verified review includes a hands-on test, and a reviewer emails you to ask for test access, so have the sandbox account ready for that request. Fill it with sample data, because reviewers list records, run searches, and exercise write tools on resources in that account. Community listings don't need a test account at all.